**Q: I've been reading through the claude-for-manufacturing plugin, and I figured that when a skill updates a quality register row it just sends the fields that changed and the rest stay as they were. Is that how it works?**

No. An update rewrites the whole row. Quality register records in the claude-for-manufacturing plugin are stored as `ArtifactData` documents, one per nonconformance report (NCR), and `ArtifactData` `set` replaces the document rather than merging into it. For that reason the quality register record contract has a skill read the existing row first and carry forward every field it does not own. This matters because two skills share each row: `ncr-writeup` writes the NCR fields, and `root-cause-capa` adds the investigation fields.